To account for the certificate authorities (CAs) listed on an MCP tunnel in Claude Enterprise, no install can be left out: one that is stopped counts, and so does one that sits on the same cluster or host as another. Docker Compose installs are reached through their individual deployment directories, and Helm installs by their individual names and cluster contexts. A host added later has its first host's CA. What you print from each install is its CA fingerprint.